Claude was identified by HubSpot as one of the preferred solutions in its AI tech stack after the company evaluated multiple AI tools. On the engineering side, the deciding factor was Claude Code's first-class support for the Model Context Protocol (MCP). That support allowed the team to connect Claude directly to HubSpot's existing services and internal systems.